Friday afternoon was set aside for a dull chore: a developer inherited a chess-lesson annotator that still calls the deprecated Claude Opus 4 (`claude-opus-4@20250514`) on Claude Models on Google Cloud (Google managed). The plan was to search the repository and edit each call by hand.

Claude Code can migrate a project's code to a newer Claude model. The developer runs this in Claude Code:

```text
/claude-api migrate this project to the latest Claude Opus model
```

Two conditions of this Google Cloud offering are worth checking afterward. Regional endpoints such as `"us-east5"` serve only Claude Sonnet 4.6 and earlier models, so a newer model needs the `"global"`, `"us"` or `"eu"` region value. And if the migrated code calls Claude Opus 5.6 (`claude-opus-5-6`), the Google Cloud project needs data sharing turned on or zero data retention approved for that model, or requests return a 403 error.